`sample_epistemic`, `simulate_trial`, `analyze_trial` and `program_success` are the example function names given in the simulation brief of the Clinical Trial Forecast skill, found in the anthropics/life-sciences repository. They illustrate a style rule for `simulate.py`, the script that runs the trial simulation: "every function short and named for what it does in the trial". The four names are examples, and the brief's list ends with an ellipsis, leaving it open to others.